**Getting significant ATAC peaks into a motif tool**

To look for motifs in peaks that differ in accessibility between groups of cells, the peaks first have to be written out for an external tool. One route takes the peak names from the index of `da_sig`, the significant differential accessibility results, selects the matching rows of the coordinate table `peak_bed`, and saves them as a headerless, tab-separated BED file:

```python
sig_peaks = da_sig.index.tolist()
peak_bed[peak_bed['peak'].isin(sig_peaks)].to_csv("significant_peaks.bed", sep='\t', index=False, header=False)
```

HOMER, MEME or chromVAR then performs the motif analysis. This procedure comes from `atac_peakvi.md`, the PeakVI reference of the scvi-tools skill in Anthropic's bio-research plugin.